Updating or archiving a workspace can detach an organization's External Storage (a bucket the organization owns and registered) so that no workspace uses it any more. The bucket stops receiving new data once the detach takes effect, while its existing contents remain until they expire. This state is called draining, and the Claude Compliance API logs its start as `org_external_storage_draining`.

```http
GET /v1/compliance/activities?activity_types[]=org_external_storage_draining
```